# Design note: scoping a GitHub token for Claude Code sessions behind the Agent Proxy

**Context.** Our self-hosted runners sit behind the self-hosted Agent Proxy (public beta) and don't use Anthropic-managed git, the git access that claude.ai arranges for a session. Claude needs to push branches and open pull requests.

**Credentials.** We save one GitHub token without admin rights twice, in a bundle that applies to these sessions. As a Bearer credential for `api.github.com` it lets Claude call the REST API with `curl`. As a Basic credential for `github.com`, with the username `x-access-token` and the token as password, it covers branch pushes. Any method restriction we add keeps `GET` and `POST`.

**What the proxy refuses.** On github.com's REST API it rejects known requests that use a saved credential to:

* get a token or secret
* delete a repository or an organization
* grant lasting access, which includes adding a key, adding a person and transferring a repository

On other hosts, a saved credential is bounded by our rules and by the token's own permissions, so we rely on those.

**What the proxy lets through.** Other requests to github.com are sent with the saved credential attached. Edits to settings, branch protection and webhooks are among them. We therefore grant the token the fewest permissions the work needs and put any further policy in a request hook.

**Rejected alternative.** Handing a more powerful credential to git inside a lifecycle hook would not keep it away from sessions. A hook can end up running a credential helper or filter driver that a session named in git config, so whatever credential a hook gives git counts as obtainable by a session.